**List Telemetry Destination Workspaces on Google Cloud (Anthropic managed)**

List Telemetry Destination Workspaces, a beta endpoint that returns a telemetry destination's workspace list, is called on Google Cloud (Anthropic managed) through `claude.googleapis.com`. The URL places the project and `locations/global/claudeOrganization/invoke` ahead of the `/v1/organizations/...` path. Its bearer token is a gcloud application-default access token, printed inline by the command.

```bash
curl https://claude.googleapis.com/v1/projects/$ANTHROPIC_GOOGLE_CLOUD_PROJECT/locations/global/claudeOrganization/invoke/v1/organizations/telemetry_destinations/$DESTINATION_ID/workspaces \
    -H 'anthropic-version: 2026-10-21' \
    -H "Authorization: Bearer $(gcloud auth application-default print-access-token)"
```